playwright-mcp is an MCP server, one of many existing servers built on the Model Context Protocol, that gives Claude browser automation capabilities. Connected to Claude Code, it serves two purposes in a development workflow: testing and troubleshooting. Claude Code can use it because Claude Code has an MCP client built in, and servers are registered with `claude mcp add`.